**Q: What should a decoded Azure managed identity token look like when I'm using it for Claude API federation?**

A v2.0 token from Microsoft Entra ID, the version that the standard Workload Identity Federation setup assumes, has this payload:

```json
{
  "iss": "https://login.microsoftonline.com/<TENANT_ID>/v2.0",
  "sub": "9f8e7d6c-1a2b-3c4d-5e6f-...",
  "aud": "<APP_ID>",
  "oid": "9f8e7d6c-1a2b-3c4d-5e6f-...",
  "tid": "<TENANT_ID>",
  "azp": "<IDENTITY_CLIENT_ID>",
  "ver": "2.0",
  "exp": 1775527120
}
```

The issuer, `iss`, is specific to your tenant, and `tid` holds the tenant ID. Both `sub` and `oid` contain the managed identity's object ID, while `azp` contains its client ID. In `aud` you'll find the client ID of the app registration that represents the Claude API audience. The `ver` claim gives the token version, and `exp` gives the expiry. If `ver` reads `1.0`, the claim names and values differ from these.